Where should a Python or TypeScript developer start when adding browser use to a Claude Platform application? Handling Claude's browser tool calls by hand is a supported route, but it isn't the recommended first step. The suggestion is to begin from a partner's integration or from SDK support built for this tool. That support takes the form of a browser toolset class found in both the Python SDK and the TypeScript SDK, and it has beta status.